A `document` block in the Messages API of the Claude API carries a source document inside the user message, next to a `text` block holding the question. Adding `"citations": {"enabled": True}` turns on citations, which point Claude's claims to supporting passages. For plain text, the block's `source` has type `text` and media type `text/plain`. With the Python SDK and `claude-opus-5-6`:

```python
client = anthropic.Anthropic()

response = client.messages.create(
    model="claude-opus-5-6",
    max_tokens=1024,
    messages=[
        {
            "role": "user",
            "content": [
                {
                    "type": "document",
                    "source": {
                        "type": "text",
                        "media_type": "text/plain",
                        "data": "The grass is green. The sky is blue.",
                    },
                    "title": "My Document",
                    "context": "This is a trustworthy document.",
                    "citations": {"enabled": True},
                },
                {"type": "text", "text": "What color is the grass and sky?"},
            ],
        }
    ],
)
print(response)
```